**Accepted risk or Failed on a passing automatic control**

Accepted risk and Failed attestations on an automatic control get their own clear confirmation on claude.ai's Security posture page when a note says that the attestation is not in effect because the control's check passes. The refusal message you got has no influence on it. It states that any comment saved with the attestation will be deleted and that clearing cannot be undone, using "reason" for an accepted risk. The sentence about a comment that could not be loaded is omitted.